A podcast-production agent on Claude Fable 5.2 fetches an episode transcript, and its developer wants to say "quote timestamps in this answer" without the instruction lingering for the rest of the session.

The Claude API fits this with a turn-scoped system message: a `role: "system"` message that carries `"clear_at": "next_user_message"`. It applies until the next user message and then renders nothing. The feature requires the beta `mid-conversation-system-clear-at-2026-08-21`.

```json
{"role": "system", "clear_at": "next_user_message", "content": "Quote timestamps in this answer."}
```

The message is appended after the `tool_result` message it applies to and stays in the history afterwards. Claude Fable 5.2 has preserved thinking, which checks each `thinking` block against the messages before it, so deleting the reminder would be an edit. If the agent moves to Sonnet 5.5, it should not send a per-turn reminder after every tool result, in any form.